**Organization Analytics connector** is a Claude for Government setting that makes the connector of the same name available to organization owners in Claude Desktop. The setting is found on the **Config** page of the admin portal and is off by default. While it is off, requests to the Organization Analytics connector are refused.